Strict type definitions are the house style for a tram-depot maintenance summarizer, and its developer must declare the shape of the reply that arrives after trading an identity provider's JWT for Claude API access.

That trade is the Workload Identity Federation (WIF) exchange at `POST /v1/oauth/token`. Its reply is a standard OAuth 2.0 token response (RFC 6749 §5.1) with four fields:

| Field | Type | Meaning |
| --- | --- | --- |
| `access_token` | string | Short-lived token prefixed `sk-ant-oat01-` |
| `token_type` | string | Always `Bearer` |
| `expires_in` | integer | Seconds until the token expires |
| `scope` | string | OAuth scope granted by the matched federation rule |

Only `expires_in` is numeric, and it counts seconds remaining, so it should not be parsed as a timestamp. The summarizer then presents the access token in a header on its Claude API requests:

```http
Authorization: Bearer <token>
```